**Getting a 400 from Claude Opus 4.6 on Amazon Bedrock in Rust, with a bare `bedrock::ClientBuilder::from_env()` client. What might be missing?**

Check for the version header. Claude models numbered 4.6 or lower don't support API version `2026-10-21` on Bedrock, and requests that send it can return a 400 error. With the Anthropic Rust SDK, those models require `anthropic-version` set to `bedrock-2023-05-31` on the builder, before `.build()?`:

```rust
use anthropic::platforms::bedrock;

let client = bedrock::ClientBuilder::from_env()
    .region("us-west-2")
    .default_header("anthropic-version", "bedrock-2023-05-31")
    .build()?;
```

Credentials need no extra code here. `from_env()` relies on the default AWS credential providers, such as `~/.aws/credentials` or the `AWS_ACCESS_KEY_ID` and `AWS_SECRET_ACCESS_KEY` environment variables.